Cutting a $70 bill to $35 without changing models is possible for a Claude Opus 4.6 job of 4 million input tokens and 2 million output tokens. At base prices, the input costs $20 ($5 per million) and the output costs $50 ($25 per million). Both amounts drop by half, to $10 and $25, when the requests are sent through the Batch API, which is priced at 50% off input and output.